**Whose settings and billing apply in one Enterprise Grid workspace**

When a single workspace of a Slack Enterprise Grid is connected to Claude Tag on its own, the settings and billing used in its channels come from the Claude organization it was paired with. An admin who wants to know which organization governs `@Claude` in those channels should look at who holds that pairing. The link is made with the pairing code that begins `workspace_`, as opposed to the Grid-wide code that begins `enterprise_`.